**Anatomy of a `tool_use` content block on the Claude API**

`tool_use` is both a `stop_reason` value and a content block type in the Claude Messages API. Both appear when Claude wants a client tool run, that is, a tool that your own code executes. A response can carry one such block or more, each with three fields: `id` (a unique identifier for that particular block), `name` (the tool being used) and `input` (an object with the arguments for the tool).

```json
{
  "type": "tool_use",
  "id": "toolu_01A09q90qw90lq917835lq9",
  "name": "get_weather",
  "input": { "location": "San Francisco, CA" }
}
```